**What's a "no-change rebuild control", and do I need one if I've already measured run-to-run eval noise?**

You need one when the thing you're tuning is itself produced by a stochastic generation, such as a built index or wiki, as opposed to a fixed prompt. The control is simple: rebuild the artifact with no edits and evaluate the result. The difference between builds is build variance. Repeating the eval against a single build doesn't reveal it, because the artifact never changes across those repeats. In a cost-reduction search for a Claude app, run this control before judging any edit to the artifact. Otherwise a shift in score or cost after an edit and rebuild could come from the rebuild alone, and you would credit or blame the edit for it.